A bookkeeper signed up for Claude on her own last year using her work email address. Her firm has now bought a Claude Team plan, and the office manager wonders whether that address is already "taken" and whether a second one is needed.

No workaround is required. Team and Enterprise plans can invite someone who already uses Claude personally with their work email. The office manager, as an Admin, goes to Organization settings > Members, clicks "Add member," and enters the address, which must be on one of the organization's allowed email domains.

After the bookkeeper joins, she has two accounts: her personal one and the Team plan one. To move between them, she clicks her initials or name in the lower left corner of Claude and picks the account from the menu.